Tomasz maintains reporting scripts for a pension fund. Every time he adds a generated document, he copies one block that calls Claude and a second block that fetches the resulting file, and the copies have started to drift apart.

The Claude Cookbook notebook "Claude Skills for financial applications" handles this in Python with one helper of its own, `create_skills_message`. It takes the client, the prompt, the skills list (which selects Anthropic's Excel or PowerPoint skill) and a `prefix`, and it returns both the API response and the download results:

```python
response, results = create_skills_message(client, prompt, skills, prefix="portfolio_analysis_")
```

The helper ends by handing `prefix` to `download_all_files`, one of the notebook's utilities:

```python
results = download_all_files(client, response, output_dir=str(OUTPUT_DIR), prefix=prefix)
return response, results
```

Both functions belong to the notebook's own code, so Tomasz brings them into his project. The notebook needs Anthropic's Python SDK 2.0.0 or later.